**Q: I was told that MCP events come with sequence numbers and exactly-once delivery. Where is the sequence field?**

There isn't one. The MCP Events extension (SEP-3415, created 2026-10-05) gives no protocol-level guarantee of event ordering, exactly-once delivery or transactional consistency. It has no logical clocks, sequence numbers or ordering constraints across subscriptions.

Two mechanisms it does provide are cursors and `eventId`. A cursor is an opaque, server-managed position in the event stream, and it lets the client pick up where it left off after a disconnect or a crash. The `eventId` field on each event supports client-side deduplication within a subscription, so the client can detect and discard duplicates that arise during reconnection. An event occurrence has the form `{eventId, name, timestamp, data, cursor}`.